The User Profile API is an example of an Amplitude API that the **Amplitude** connector entry in Claude Tag doesn't cover. It lives on its own host, `profile-api.amplitude.com`, and authenticates with a different header. To give Claude access to this API, or to another Amplitude API that the entry leaves out, an admin connects it as a custom service.